**Q: Is the keyless authentication option for the Claude Platform still in some kind of preview, or can I actually use it now?**

It is out of preview in the sense you mean: on June 17, 2026, Anthropic announced that Workload Identity Federation (WIF) was generally available on the Claude Platform. WIF is the feature that lets a workload authenticate with an identity it already has, such as an AWS IAM role or a GitHub Actions token, and receive a short-lived, scoped credential at request time in place of a static API key. The general availability announcement said that WIF works with any OIDC-compliant identity provider and covers all Claude API endpoints.